A network equipment maker's red team already takes part in Anthropic's Cyber Verification Program for its firmware-analysis tool on Claude Platform on AWS. A colleague proposes dropping out of that program first, fearing that it would clash with a safeguards beta the company wants to add.

Leaving is unnecessary. Enterprise Frontier Safeguards (EFS), currently in beta, can be combined with the Cyber Verification Program. The colleague's caution does apply elsewhere, because some other Anthropic access programs can't be combined with EFS. The way to settle it is to list every program that the company's organizations use, including those outside the red team, and give that list to the Anthropic account team or to Anthropic support. EFS also remains limited to eligible organizations, for internal use unless Anthropic approves offering it to customers.